**Reading a null or partial connector transfer figure**

A Claude Enterprise report that runs from 2026-12-01 through the end of that month includes connector file transfers only from 2026-12-14 onward, the date counting starts. A null value has one of four causes: a project filter on the row, a customer-managed encryption key on the organization, no measured day among those covered, or a value that could not be read for that request. These rules govern both `connector_file_upload_count` and `connector_file_download_count` in the Claude API's beta List User Activity endpoint (`GET /v1/organizations/analytics/users`), called with a `read:analytics` key.